**Worked example: a screenshot goes in, an SVG diagram comes out**

A developer has a Claude-powered app that reads a whiteboard screenshot and redraws it as an SVG diagram. She is improving it with the `/claude-api hillclimb` workflow, which runs a fixed eval, studies the failures, applies a change and runs the eval again. Nobody can judge a redrawn diagram from a filename, so each case has to let the reviewer see both the screenshot and the SVG. The full report viewer has prebuilt slots for this in its Transcripts tab, and her eval runner only has to fill them. Without the full viewer, the reviewer opens each file from its referenced path.

The screenshot is an input, so it belongs on the case's row in `results.jsonl`, and the full viewer places it above the first user turn:

```json
{ "prompt_id": "case_8", "rep": 0, "prompt": "...full prompt text...",
  "attachments": [{"kind":"image","ref":"baseline/inputs/case_8.png","alt":"whiteboard screenshot"}] }
```

The diagram is an output. In round 2 the runner saves it to disk under the variant directory `v2/` and attaches it to the trace turn that produced it, with a `ref` relative to the flow root. The full viewer shows it below that turn:

```json
{"role":"assistant","content":"...","attachments":[{"kind":"svg","ref":"v2/out/case_8.svg"}]}
```

Her model's reply also contains the SVG markup in a fenced block. The viewer allows one slot per artifact: because this turn has `attachments`, the inline-render toggle for fenced blocks in its text is suppressed. The drawing appears once, in the attachment slot, and the markup in the response stays plain source.